Leaving the model unchanged while overriding other settings calls for omission in Claude Managed Agents (beta). In an `agent_with_overrides` object an absent field means "inherit from the agent version", whereas `null` means "clear this for the session". A session always needs a model to run, so a request to clear it cannot succeed. Sending `"model": null` instead of dropping the key gets the create call rejected with a 400 error named `agent_model_required`.